# How to compact a message thread at a token threshold

A message thread on Claude Platform is an append-only conversation: a create request starts it, and continue requests extend it from an earlier response `id`. Threshold compaction (beta) can summarize a thread on the Claude API, Claude Platform on AWS, and Claude in Microsoft Foundry, with a restart at the end.

1. **Configure from the first request.** Send the `compact_20260112` edit and the beta headers `message-threads-2026-08-12` and `compact-2026-01-12` on the create request and on every request after it. These are fixed fields, so never change them, `trigger` included. The thread behaves normally below the trigger.
2. **Watch for a `compaction` block.** At the trigger the API writes the summary and stops with `stop_reason` `"compaction"`. Other blocks, such as server tool blocks, might be present. Neither the response nor the request's messages are stored, so continuing from this `id` yields a 404 error.
3. **Inspect `content`.** A `null` value means no summary exists, so do not proceed to the next step.
4. **Create a new thread.** Send `system`, `tools`, the edit and the same headers. The first message is an `assistant` message holding the block and nothing else.
5. **Continue from the new thread's first response `id`.** Your local copy now begins at that `assistant` message, which is the replay point after a 404 error.

The body for step 4:

```json
{
  "model": "claude-opus-5-6",
  "max_tokens": 16000,
  "cache_control": { "type": "ephemeral" },
  "system": "You are a support agent for Acme. Keep replies short.",
  "thread": { "type": "create" },
  "context_management": {
    "edits": [{ "type": "compact_20260112", "pause_after_compaction": true }]
  },
  "messages": [
    {
      "role": "assistant",
      "content": [
        {
          "type": "compaction",
          "content": "Summary of the conversation: the user asked about a late order. The agent confirmed that it shipped on Monday. The user then asked how long standard shipping usually takes."
        }
      ]
    }
  ]
}
```